**Why session creation happens on a separate machine**

Anything readable on the host that executes a Claude Managed Agents (beta) agent's tools is potentially readable by those tool calls, and that includes a Claude API key. For this reason a self-hosted setup on the Claude API assigns session creation and queue stats checks to your own machine, using the `ant` CLI or an SDK with `ANTHROPIC_API_KEY`. The host that runs the worker never gets that key. It is given `ANTHROPIC_ENVIRONMENT_ID` and the worker's own credential, `ANTHROPIC_ENVIRONMENT_KEY`.